How does a Python program give an analyst agent spreadsheet know-how plus an in-house skill? With Claude Managed Agents in beta, it names the agent, picks the model, writes the system prompt and lists both skill references in one call. The Excel skill is Anthropic's own, while `skill_abc123` stands for an ID issued by the Skills API. That call is `client.beta.agents.create`:

```python
skills = [
    {"type": "anthropic", "skill_id": "xlsx"},
    {"type": "custom", "skill_id": "skill_abc123", "version": "latest"},
]
agent = client.beta.agents.create(
    name="Financial Agent",
    model="claude-opus-5-6",
    system="You are a financial analysis agent.",
    skills=skills,
)
```